Some post-closing tasks belong to HR, IT, facilities or the business, with legal reviewing or advising. Customer letters (business), employee communications (HR) and benefits coverage confirmation (HR, with legal advice on COBRA and plan terms) fall on Day 1. The data migration privacy review (IT) and the check of real estate leases for assignment provisions (facilities) fall on Day 30, and HR harmonization documentation falls on Day 90. Such items are tagged legal-supports, as distinct from legal-owns, in integration-management, a skill in the corporate-legal plugin of Anthropic's claude-for-legal repository.